Every time Claude wants to look something up online, a grants researcher has to stop reading and click to allow it. On a long literature review in Claude Desktop, that adds up to dozens of interruptions, and she asks her administrator whether she can simply let the lookups run.

The prompts come from **Require approval for each search**, a Claude for Government setting that is on by default. While it is on, approval is required each time Claude uses web search, in Claude Desktop and in Claude Code. A tenant administrator or organization owner can turn it off on the admin portal's **Config** page, under **Integrations**. Turning it off does not switch everyone to automatic searching. Instead, each member chooses whether to approve each search or allow searches automatically, so the researcher can allow them while a colleague keeps approving one by one.